The maker of a construction estimating app has written a keyword filter that guesses which questions need real computation and routes them separately. The filter keeps guessing wrong. With the code execution tool in the Claude API, a sandbox for Bash commands and file operations, the model makes that judgment.

On a supported model such as `claude-opus-5-6`, Claude evaluates whether running code would help with the question. It runs code when the request benefits from computation or file handling. That includes non-trivial math with large numbers, many steps, or precision-sensitive results. It also covers data analysis, file parsing, visualization, algorithm execution, and simulation. Explicit requests to "run," "compute," or "execute" count too.

The estimator can drop the filter and include the tool in its requests. A multi-step materials costing or a schedule simulation falls into the categories where Claude runs code.